**I just got a run of the Clinical Trial Forecast skill going and I'd love to look at what the research phase came up with. Where are those answers kept?**

Look under `research/` in the project folder. The Clinical Trial Forecast skill, part of the anthropics/life-sciences repository, stores research answers as `research/iterNN/qNN.json` and `qNN.md`. The number check is saved beside the answers as `qNN.check.json`:

```
research/iterNN/qNN.json
qNN.check.json
qNN.md
```

The research phase is the third of the skill's five phases. It answers questions from the files you supplied and re-derives the key numbers.